**The "Automatically import earlier third-party sessions" switch**

**Automatically import earlier third-party sessions** is a switch in the Enterprise Admin Console, found at **Organization settings > Desktop 3P > Capabilities** under **Claude.ai data import**. Turned on, it migrates Claude Desktop users' earlier work; turned off, it skips the migration. Its default depends on the inference provider. A configuration file imported into the console can change the switch in either direction, so the administrator should look at it again after clicking **Replace configuration** and before users sign in.